Sara Hoang is comparing coding agents for her agency and wants one that can react when something changes upstream. In the last column of the MCP Extension Support Matrix she sees words such as "Push" or "Poll, push" and assumes they are examples of what a client can do.

They are limits. That column tracks the Model Context Protocol's Events extension, which has three delivery modes: poll, push and webhook. When an entry names modes, the client supports only those. Claude Code is listed with "Poll, push", so webhook delivery is not included; OpenCode is listed with "Push" alone. A client marked with a check supports all three modes. Sara should match the named modes against how her events need to arrive. The matrix is community-maintained, and most of these implementations track the draft specification.